Unattended Claude Managed Agents runs still need a response when a tool call stops to wait for approval, which the `auto` permission policy can cause. With no human available to judge the call, approving everything is ruled out: an application should never reply `allow` across the board. The correct reply from the event-stream loop in an unwatched run is `deny`.